**Q: I saw something called Pyvar Operational Risk on the Claude marketplace. What is it, and how much ground does it cover?**

Pyvar Operational Risk is a plugin listed on the Claude marketplace at claude.com/marketplace/plugins/pyvar-operational-risk. According to its listing, it provides 44 operational-risk functions. The listing names the areas as LDA, AMA, SMA, RCSA, KRI, scenario analysis, BEICF, and cyber, model and IT risk.

LDA is the loss distribution approach, which the plugin's skill description pairs with AMA as "LDA/AMA". SMA appears there as Basel SMA capital, RCSA as a scoring function, and KRI in the form of breach detection. The listing page carries an "Add to Claude" button.